**Halving eval noise takes four times the runs**

Doubling the runs in a pass-rate eval of a Claude application does not halve its noise; quadrupling them does. Twenty-five cases repeated twice leave roughly ±14 points of uncertainty, and reaching about ±7 takes 200 runs in total, whether through extra cases, extra repetitions or both. The square root behind this comes from the approximation for the eval's noise floor, `1/sqrt(n·reps)`, where n counts cases and reps counts repetitions per case.